`references/schemas.md`, a file in Anthropic's skill-creator skill (claude-plugins-official repository), gives the exact schema that the eval viewer expects for `benchmark.json`. The skill points Claude to it for the case where `benchmark.json` is generated manually instead of by the aggregation script. It adds an ordering instruction as well: each with_skill version, meaning the run made with the skill, goes before its baseline counterpart.